**Seeing why content was blocked, flagged or sent to review**

An auditable verdict needs evidence behind it. While the Claude Cookbook content moderation engine walks a rule's condition tree, it records each assertion in a trace and preserves the all/any/not nesting. The readable report lists the decision, actual values next to assertions, out-of-scope rules and undeterminable fields. With a null bonus amount in the guide's synthetic demo, it looks like this:

```
DECISION: NEEDS_REVIEW
  ? [flag] bonus_cap_flag  — could not determine: bonus_amount_usd
  ? [block] nj_bonus_cap_block  — could not determine: bonus_amount_usd
```

In Python, the report comes from `evaluate(rules, fields, context).explain()`.